**Step 1 of the Task 5 workflow: input files**

Step 1 of the Task 5 (Report Assembly) workflow in Anthropic's initiating-coverage skill, from the anthropics/financial-services repository, tells Claude to verify that five input files exist:

```
[Company]_Research_Document_[Date].md         (Task 1)
[Company]_Historical_Financials_[Date].xlsx   (Task 1)
[Company]_Financial_Model_[Date].xlsx         (Task 2 with Task 3 tabs)
[Company]_Valuation_Analysis_[Date].md        (Task 3)
[Company]_Charts_[Date].zip                   (Task 4)
```

Claude is to use its file operations for this check. The finished equity research report is written out as a Word document named `[Company]_Initiation_Report_[Date].docx`.